**The same retry block copied into six files**

A history quiz generator calls Claude from many places in its codebase through an Anthropic SDK. Wherever a request might be declined, someone pasted a block that says "if declined, try this other model." The copies have drifted apart, and two of them name different backup models.

Client-side fallback replaces those blocks. It is a middleware in the Anthropic SDKs, where middleware means a hook that runs before each request is sent and after its response is received. When a request is refused, the middleware retries it on the fallback models that you list.

Refusals of this kind come from safety classifiers on some models and arrive as normal responses rather than errors. With client-side fallback, the team states its list of fallback models, and the SDK performs the retry from within the application.